**Exit code 2 in Claude Code hooks**

Exit code 2 is the blocking exit code for a Claude Code hook, a user-defined handler that runs at a set point in a session. On events that can block, Claude Code stops the action that triggered the hook. A `PreToolUse` hook that exits 2 blocks the tool call, and a `UserPromptSubmit` hook that exits 2 rejects the prompt. Whatever the hook wrote to stderr becomes the message attached to the block. The exception is a hook that also printed JSON making a blocking decision, because Claude Code then uses that decision's reason.